**Q: How do I start sprint planning with Anthropic's product-management plugin? What do I type after the command?**

Use the slash command for the sprint-planning skill. The skill file in the anthropics/knowledge-work-plugins repository shows its usage as:

```
/sprint-planning $ARGUMENTS
```

Here `$ARGUMENTS` stands for whatever you type after the command. The skill's argument hint, which suggests what to supply there, is "[sprint name or date range]". So you follow `/sprint-planning` with either the name your team gives the sprint or the dates it covers. The skill then works on scoping the sprint, estimating capacity and setting clear goals.